`subject_prefix` is the field in an Anthropic federation rule's `match` block that holds the AWS IAM role ARN for Claude API Workload Identity Federation (WIF). It should be as specific as the workload allows, which means the exact role ARN:

```json
"subject_prefix": "arn:aws:iam::123456789012:role/inference-worker"
```

Broadening it, for example to `arn:aws:iam::123456789012:role/*`, is appropriate only when multiple IAM roles should map to the same Anthropic service account.